**Refreshing balances for selected wallets in TRES Finance**

Updating balances for only a couple of wallets takes a lookup before the collection call, since the user supplies wallet names and the mutation takes IDs. A query on `internalAccount` resolves the names. The confirmation summary then shows each resolved wallet alongside its address and chain, and after approval the scoped, balances-only job is triggered:

```
triggerCommit(balancesOnly: true, internalAccountIds: [...])
```

Claude follows these steps for two Ethereum wallets, Treasury Hot and Treasury Cold, in the second illustrative example of tres-data-collection-commit, the data-collection skill in the TRES Finance plugin.